**What has to be inside the JWT I send as `client_assertion` in Claude Platform OAuth, and how long can it live?**

In the Claude Platform OAuth beta, the assertion from your identity provider needs five claims. `iss` is the provider's issuer URL, exactly as registered through Workload Identity Federation. `sub` is your back end's subject, which must match your app's subject pattern if one is set. `aud` is the single audience from your app's settings. `iat` is the issue time, and `exp` is the expiry.

```json
{
  "iss": "https://idp.example.com",
  "sub": "workload:prod:claude-integration-backend",
  "aud": "https://auth.claude.com",
  "iat": 1791230000,
  "exp": 1791230300
}
```

The gap from `iat` to `exp` can't exceed your issuer's maximum lifetime, 1 hour by default. This example uses 300 seconds.